**I thought a Managed Agents coordinator had one roster shared by subagents and workflows. Is setting `predefined_agents` once enough?**

There are two lists. In the `multiagent_20261001` block of Claude Managed Agents (beta), `subagents` (delegation to separate threads) and `workflows` (runs for work with many pieces) each take their own `predefined_agents` and their own `inline_agents` setting. The two can differ, as in this Python configuration for a research lead, where `worker` is a cheaper agent created beforehand:

```python
"subagents": {"type": "enabled", "predefined_agents": [worker.id, {"type": "self"}],
              "inline_agents": {"type": "disabled"}},
"workflows": {"type": "enabled", "predefined_agents": [worker.id],
              "inline_agents": {"type": "disabled"}}
```

Here subagents can be the worker or a copy of the lead (`self`), while only the worker is listed for workflows.